**Q: We'd like people to use Claude Tag only in Slack channels, not in private messages. Is there a setting for that, and who can change it?**

Yes, it's the **Allow direct messages** toggle in the Claude Tag admin settings. It controls whether members can message Claude in a one-to-one DM or in a group DM, which is a Slack direct message among several people. The toggle is on by default, and you must be an Owner of your Claude organization to change it.

With the toggle off, Claude is reachable only in channels. There's a billing effect too: no DM from a member without a Claude account bills to your organization while it's off. The same toggle governs one-to-one and group DMs, so turning it off closes both.